**`Apps.Projects.Tags.Get` and `.Update` (Anthropic Go SDK, beta)**

`client.Beta.Organization.Apps.Projects.Tags.Get` reads the tags of a Claude project, and `.Update` on the same service updates them. These beta methods of the Anthropic Go SDK share the path /v1/organizations/apps/projects/{claude_project_id}/tags, with `Get` using GET and `Update` using POST. Both take a context, a `claudeProjectID` string and a params struct, and both return `*anthropic.BetaProjectTags`.

```go
client.Beta.Organization.Apps.Projects.Tags.Get(ctx context.Context, claudeProjectID string, query anthropic.BetaOrganizationAppProjectTagGetParams) (*anthropic.BetaProjectTags, error)
client.Beta.Organization.Apps.Projects.Tags.Update(ctx context.Context, claudeProjectID string, params anthropic.BetaOrganizationAppProjectTagUpdateParams) (*anthropic.BetaProjectTags, error)
```